`tunnel_id` is the path parameter of the Claude Admin API's Create Tunnel Certificate endpoint, which is in beta and deprecated in favor of `/v1/tunnels`. It is a string containing the ID of the Tunnel, such as `tnl_01Hx9Kp2RtQvMn3sWbYdLcF8`, and it selects the MCP tunnel that the CA certificate is registered for. With that ID filled in, the request line reads:

```
POST /v1/organizations/tunnels/tnl_01Hx9Kp2RtQvMn3sWbYdLcF8/certificates
```